**91% adoption and about 400 skills in four weeks**

A 91% adoption rate in North America and roughly 400 employee-written skills, custom additions to what Claude can do, are the headline numbers Anthropic's case study gives for one agency-wide deployment. The plan had called for Claude to be live for every employee within a week, and the rollout ended up taking four weeks to reach about 1,000 people. The product was Claude Cowork, and the company was the media agency Brainlabs.